**Chat retention and project retention differ. Which one wins?**

*I'm an Owner on Claude Enterprise. If I give chats one retention period and projects another, I figured the chat setting would always govern conversations. Is that right?*

Not quite: the project setting takes priority. In the Claude Enterprise plan's custom data retention controls, the custom retention period you set for projects supersedes the custom retention period you set for any chats. The two also count from different events. A chat's period starts at its last message, while a project's period starts when the project was last updated, which includes chat creation or changes to its knowledge base. Check both values before saving, because data outside the new period is deleted immediately and permanently.